A medical writer at a device company has just dropped her department's Markdown outline into the chat. She wants proof that it was registered and will shape the finished document.

In Anthropic's anthropics/healthcare repository, the Clinical Trial Initialization Skill of the clinical-trial-protocol skill gives Claude three instructions when a user provides a custom protocol template file. It notes the file path or name in the conversation. It stores a reference in the `user_provided_template` field of the metadata file. Then it confirms with "✓ Custom template received: [filename]. This will be used in protocol generation."

The field in `waypoints/intervention_metadata.json` has this shape:

```json
"user_provided_template": {
  "provided": true or false,
  "file_path": "Full path to the user-provided template file (if provided)",
  "file_name": "Original filename (if provided)",
  "notes": "Any notes about the template source"
}
```

She can look for the confirmation message and check that field.